The result of validating a GitHub-hosted plugin marketplace cannot be fetched again later, because it is not stored; a caller that wants it afterwards has to keep the response. That response carries `valid`, `ref`, `commit_sha`, `total_plugin_count`, `plugin_errors`, `plugin_warnings`, `manifest_error` and `manifest_error_code`, with `"type": "plugin_marketplace_validation_report"`. It is a `BetaPluginMarketplaceValidationReport`, returned by the Validate Plugin Marketplace Repository endpoint of the Plugins API, which is available only to Claude Enterprise organizations without HIPAA readiness enabled.